**Specification: a local fake of Managed Agents list endpoints**

*Purpose.* Front-end developers need a stand-in server that paginates the way most Claude Managed Agents (beta) list endpoints do, so that client mistakes surface on a laptop.

**R1. Accepted query parameters.** The fake reads `limit` (the largest number of items per page) and `page`. Routes that imitate a sortable endpoint also read `order`, with the values `asc` and `desc`.

**R2. Cursors look meaningless.** In the real API, `page` takes an opaque cursor copied from an earlier response's `next_page` or `prev_page`. The fake must issue random-looking strings, never 1, 2, 3, so that a client treating `page` as a counter breaks early.

**R3. End of list.** The last page carries `next_page` set to `null`, the API's signal that nothing remains.

**R4. Sort direction is remembered.** Real cursors encode the `order` of the request that produced them. When a cursor arrives with the opposite `order`, the fake answers 400 in the standard error envelope (the message text here is a placeholder):

```json
{
  "type": "error",
  "error": { "type": "invalid_request_error", "message": "..." },
  "request_id": "req_..."
}
```

**R5. `prev_page` appears on one route.** Backward pagination currently exists on `GET /v1/sessions` alone. That route emits `prev_page`, as `null` on its first page and as a cursor afterward. All remaining routes must drop the key completely. Emitting `null` there would be friendlier than production and would hide clients that index the field without checking that it exists.

*Acceptance.* A client that flips `order` while holding a cursor must fail, and a client that reads `prev_page` from a non-session list must find no such key.